The Customer Support plugin, published in Anthropic's knowledge-work-plugins GitHub repository, works out of the box with the MCP connections it includes. Those included connections cover Slack, Intercom, HubSpot, Guru, Notion, Atlassian and Microsoft 365. For the richest experience, the plugin's README advises users to connect additional data sources, and it says to do this through their Claude settings. The plugin is designed primarily for Cowork, Anthropic's agentic desktop application, though it also works in Claude Code.